While designing a database table of Claude projects, Ingrid needs a column that ties each project to the organization that owns it. The JSON in front of her offers two candidates, and she wants to pick the one that is safer to build on.

Both come from "Get project details" in the Claude Compliance API, `GET /v1/compliance/apps/projects/{project_id}`:

```json
"organization_id": "org_015eofRkKpogX7uDKUyvBTph",
"organization_uuid": "a1b2c3d4-e5f6-4789-a012-3456789abcde"
```

`organization_uuid` is the UUID of the organization that the project belongs to. `organization_id` is the organization's tagged ID, the form beginning with `org_` above, and this field is deprecated. Ingrid should key her new column on `organization_uuid`, and any older code of hers that joins on `organization_id` is worth moving over to the UUID as well.